**Q: I heard Anthropic's Skilljar training is shutting down. My company set up my courses there. Do I lose everything?**

That depends on which of two sites you use. The one closing in early December is anthropic.skilljar.com, Anthropic's old course site. The other, anthropic-partners.skilljar.com, trains companies in Anthropic's partner program and is unaffected by this shutdown. If your company put you on anthropic.skilljar.com, import your history into Claude Academy yourself before the closure, signing in with a Claude account that has the same email you used on Skilljar. Save any certificate PDFs you want by then as well. For anything else your company arranged on that site, ask the person who runs your training program.